**What do I need in place before putting a Managed Agents app in front of real users?**

*I have the agent loop working against test data. What else is missing for production?*

The Claude Cookbook production tutorial for Managed Agents, published April 8, 2026, named five pieces of machinery around the loop:

1. MCP toolsets, so the agent can reach a SaaS API without sending every call through your application.
2. Vaults, which hold credentials per end user and keep each person's tokens separate.
3. Webhooks, which drive human-in-the-loop work without a long-lived HTTP connection.
4. Resource lifecycle verbs (list, retrieve, update, archive, delete) for managing what your workspace accumulates.
5. Inference geography pinning with `inference_geo`, for cases where compliance requires model requests to run in a specific region.